Credentials for one maintenance-system connector in Claude for Manufacturing stay out of the chat entirely. They are placed in the connector's environment as `LIMBLE_CLIENT_ID` and `LIMBLE_CLIENT_SECRET`, then travel as the headers `Limble-Client-ID` and `Limble-Client-Secret`. Creating them takes a Super User, who generates the API key under Settings → Configuration → API Keys; the secret is displayed a single time. Whether the server can write has not been confirmed. The plugin's known-systems reference gives these steps for Limble CMMS, whose vendor MCP address is `https://mcp.limblecmms.com/mcp`.